**Q: Checking my understanding: in the Claude beta Messages API's computer toolset, the middle button works like the left one, with an optional position. Correct?**

Correct. The `middle_click` action clicks the middle mouse button at the specified (x, y) pixel coordinate, and it falls back to the current cursor position if `coordinate` is omitted. The `left_click` action follows the same rule for the left button.

The block type for a middle click is `BetaComputerMiddleClickToolUseBlock`, which has `type: "tool_use"`, `name: "middle_click"` and `toolset_name: "computer"`. Its `input` is a `BetaComputerMiddleClickInput`. With a `coordinate`, the click lands on that pixel. Without one, it lands where the cursor currently sits.